On Microsoft Foundry, Claude Code authenticates with Azure credentials, whether those come from a Foundry portal API key, an `az login` session or an access token issued by Microsoft Entra ID. A user who tries to sign out from inside Claude Code in this setup will find that one command is not offered. Because Azure credentials handle authentication, `/logout` is unavailable.